Retrieval Augmented Generation (RAG), which sends Claude only the document chunks that match a question, brings benefits in focus and scale. Claude can concentrate on only the most relevant content. The technique scales to very large documents and to multiple documents at once. It also works across whole document collections, so it is not restricted to questions about a single file.